**Design note: the tool list for a GitHub agent in Claude Managed Agents (Python SDK)**

The agent in this design edits code in a mounted repository and opens pull requests. It has no need to search or fetch web pages. Those requirements produce two `tools` entries and one MCP server declaration, all passed to `client.beta.agents.create`.

*Agent toolset.* We enable the toolset as a whole and list the exceptions. `default_config` switches tools on with an `auto` permission policy, and `configs` overrides that for the two web tools:

```python
{
    "type": "agent_toolset_20260401",
    "default_config": {"enabled": True, "permission_policy": {"type": "auto"}},
    "configs": [
        {"name": "web_fetch", "enabled": False},
        {"name": "web_search", "enabled": False},
    ],
}
```

*GitHub MCP server.* A `github_repository` resource gives filesystem and git access only, so creating pull requests requires the GitHub MCP server. It is declared by URL:

```python
mcp_servers=[{
    "type": "url",
    "name": "github",
    "url": "https://api.githubcopilot.com/mcp/",
}]
```

The second `tools` entry points back to that declaration. The value of `mcp_server_name` is the `name` given above:

```python
{"type": "mcp_toolset", "mcp_server_name": "github"}
```

*Credentials.* The agent definition holds none. Two distinct credentials are supplied later, on `client.beta.sessions.create`. One is the clone token, set as `authorization_token` on the `github_repository` resource. The other is the GitHub MCP OAuth credential, which sits in a vault whose ID goes into `vault_ids`. Supplying the clone token does not authenticate the agent to the MCP server, so a session for this agent is created with both.